Does turning on an audit trail tighten or loosen the rules for when Anthropic staff may view Claude API content? It does neither. Two things govern the permitted purposes: the organization's agreement with Anthropic and Anthropic's Usage Policies. Those terms apply identically before and after enablement. The only thing that enablement brings is visibility, in the form of events on the Compliance API Activity Feed, and the feature that supplies them is Access Transparency.